**Short version, please: what does any agent loop have to get right once thinking is turned on?**

Three habits apply to every Claude API agent that uses thinking.

1. Read content blocks by type. A response may carry `thinking`, `text` and `tool_use` blocks, and with adaptive thinking the thinking block can be absent.
2. Send each response back whole. In the Python SDK, that is `messages.append({"role": "assistant", "content": response.content})`. Edited or rebuilt thinking blocks get a 400 error.
3. Only add to the history. Preserved thinking ties each thinking block to what preceded it, so earlier messages stay as they are.

A loop built on these habits handles follow-up questions by appending a new user message to the same `messages` list.